A museum educator has a long article about a new exhibit and a group of visitors arriving that afternoon. She would like something the group can take part in together instead of a handout they read silently, and she has little time to build it.

One option she can find in the Claude marketplace is the Kahoot! plugin, listed with the tagline "Create kahoots instantly". A kahoot, as the listing describes the result, is a ready-to-play multiple-choice activity. According to the listing, the plugin transforms any topic, document, or link into a live, interactive learning session in seconds. That range of starting points fits her case: she could work from the article as a document, from a link to it, or from the exhibit's topic alone. The listing page offers an "Add to Claude" button.